**A teammate says Claude Sonnet 5 is eager with tools, yet my build barely calls them. Which of us is right?**

Possibly both, and your thinking setting may explain the gap. By default, Claude Sonnet 5 is more agentic than Claude Sonnet 4.6: it calls tools more readily and is quicker to run self-verification loops, where it checks its own work. That matches your teammate's experience.

The picture changes if your requests turn thinking off:

```text
thinking: {type: "disabled"}
```

In that mode Claude Sonnet 5 is less likely to pick up a tool or to consider searching. If your workload depends on tool calls while thinking is disabled, put an explicit nudge in the system prompt telling the model to use its tools.